**How do I see whether a Slack channel is allowed to use a given GitHub repo with Claude?**

Look at the channel's access table in Claude Tag's admin settings. At `claude.ai/admin-settings/claude-tag`, open the **Channels** tab under **Claude's access**, select the channel, and search its **Claude's access** table for the repository.

The repository doesn't have to have been added on that channel directly. It counts as granted if it was added on the channel's page, inherited from the channel's workspace or from the **Slack** page, or held by a bundle that applies to the channel. The table includes inherited access, so all of these show up in one place. If the repository is absent, it needs to be granted. A grant makes it available to clone; a request still has to name it.